Four levels are available to community leaders deciding what should follow a conduct violation. The sequence starts at Correction (level 1), continues through Warning (level 2) and Temporary Ban (level 3), and ends at Permanent Ban (level 4). Together these are called the Community Impact Guidelines, and they appear under "Enforcement Guidelines" in the Code of Conduct of the GitHub repository anthropics/claude-code-playground.